**Q: `drop_block_probe.py` lists some of my requests as "not evaluated". They all end with a partial assistant message. Bug?**

That's expected. A request whose last message is an assistant turn uses an assistant prefill, and Claude Fable 5.2 rejects that shape with a 400 before the preserved-thinking check runs. The probe script, which replays captured requests to find `thinking` blocks that no longer match their history, converts some older request shapes but leaves a prefill alone. The 400 then shows up in its "not evaluated" line. Those requests tell you nothing about prefix breaks, good or bad, so don't count them as clean. Convert the prefill in the captured requests yourself before measuring them on Claude Fable 5.2.